**Starting a new tunnel integration: header, token and endpoint**

A developer writing fresh code for MCP tunnels needs two things on each request: the beta header `anthropic-beta: mcp-tunnels-2026-06-22` and a WIF token whose scopes include `workspace:manage_tunnels`. These go to the Claude API rather than to the Admin API, whose route `GET /v1/organizations/tunnels/{tunnel_id}/certificates` is deprecated and due for removal when a migration window ends. The endpoint that a new integration should target with that header and token is `/v1/tunnels`.